Test-run cost estimates for a Claude-powered appliance manual chatbot look off. The developer's spreadsheet prices tokens written to the prompt cache like ordinary input, and the model being trialled is absent from the report viewer's price table.

For evals built with `/claude-api build-eval`, cost is derived from each row's `model` and `usage`. Prompt cache writes, recorded as `cache_creation_input_tokens`, are priced at 1.25× the input rate.

The full report viewer has a built-in price table. For a model not in it, the developer adds a `prices` map to `.claude/hillclimb/<flow>/_state.json` with this shape:

```
prices: {model_id: {in, out}}
```

Each model id maps to its input and output prices. The runner itself keeps recording only the model and token counts in `results.jsonl`, leaving the arithmetic to the reporting step.